Security testing has to take place well ahead of production if an organization accepts the assumption that bugs in production will, sooner or later, be discovered. Anthropic asks organizations to make that assumption, against the backdrop of AI changing how fast vulnerabilities are found and exploited. The principle is the basis of recommendation number three in Anthropic's "Preparing your security program for AI-accelerated offense," which carries the title "Find bugs before you ship them."